The settings in Claude for M365's local storage, which is scoped to the browser profile, may contain two leftover values. Versions of the add-in from early December 2026 saved there the ID of the Claude account and a one-way hash of the Entra ID object ID last seen on the device. Current versions neither use nor update these values, yet both stay with the settings, including after sign-out.